**Q: A colleague mentioned some Claude Academy "playbook" with SDLC in the name. What's it actually called, where do I find it, and is there a test at the end?**

The full title is "The AI-native SDLC playbook". It is a Claude Academy course in the "Learn the products" group at academy.claude.com/courses. The course consists of 14 lessons, with a listed duration of 1.5 hr. As for a test, its listing shows no quiz, and it shows no completion badge either. That sets it apart from several neighbors in the same group, such as "Claude Code in action", which lists 1 quiz and a completion badge.